**How long does an element ref last, and can Claude use one from tab A while working in tab B?**

A reference belongs only to the tab that produced it. In the Claude API's browser use tool (`browser_toolset_20260801`), element references (tags like `ref_3` from `read_page` or `find`) are scoped per tab. Each stays valid until that tab navigates or its DOM changes materially.

That lifetime puts an obligation on your executor, which assigns the references: don't renumber any you've already handed out for a tab until the tab navigates. Claude may still hold the earlier references, and renumbering invalidates them silently. If `ref_3` identified the search box in one read, a later read of the same page shouldn't give that box a different number.